The civil element chart built by the `claim-chart` skill of Anthropic's claude-for-legal litigation-legal plugin carries two labels. Strength, rated for each element, is `strong`, `moderate`, `weak` or `none`. State, given per cell, is `supported`, `partial`, `disputed`, `gap` or `needs-discovery`. The skill tells Claude to keep the strength rating simple because over-calibrated strength scores are noise, and it says the `weak` and `none` rows are the ones that matter.